When an organization needs to archive one of its workspaces programmatically, it sends a POST request whose path ends in `/archive`, directly after the workspace's ID:

```
POST /v1/organizations/workspaces/{workspace_id}/archive
```

This operation is called Archive Workspace. The Claude API groups it with the workspace operations of its organization API, which is in beta.